# Decision Guide: Standard MCP Authorization or Enterprise-Managed Authorization?

Two authorization models are worth comparing before rolling out Model Context Protocol (MCP) servers.

**Standard, user-driven authorization.** Each user independently authorizes an MCP client for each MCP server. For a consumer application this is the ideal model, since individuals keep control over what can access their data. In enterprise settings it leads to friction and security gaps.

**Enterprise-Managed Authorization.** This extension, `io.modelcontextprotocol/enterprise-managed-authorization`, lets an organization govern MCP server access centrally through its existing identity provider (IdP). IT or security staff manage the policies in one place, and employees no longer approve servers one by one.

Choose the extension when any of these statements describes the deployment:

| Situation | Why the extension fits |
|---|---|
| MCP is going into a corporate environment where IT manages access to all business applications | MCP servers come under the same central control |
| Specific MCP servers must be limited to authorized employees | Organizational access policies are enforced |
| Administrators want a single admin console for adding or revoking MCP server access | Access control is centralized |
| Compliance requirements call for an auditable authorization trail covering all MCP server access | The extension is intended for this case |
| Employees should reach MCP tools with the corporate SSO (single sign-on) credentials they already have | Per-service authorization flows are removed |

For employees, the extension means signing in once with their corporate identity, the same credentials they use for email, Slack and other work tools. The IdP then issues tokens for approved MCP servers, and no further per-server authorization prompts appear.

When the product is a consumer application whose users should decide for themselves what reaches their data, the standard model remains the right one.